`/steward` and PR Steward have similar names but are separate things. `/steward` is a command that you type at the Claude Code prompt to start a watch, which is Claude's ongoing work on your pull request from your own session. PR Steward is an agent that an organization sets up. If your pull request carries a PR Steward label, take over from PR Steward first, and start the watch after that.